**Hello World (Claude Agent SDK)**

Hello World is a minimal TypeScript project for the Claude Agent SDK. It sits in the `hello-world` directory of the `claude-agent-sdk-demos` GitHub repository, at https://github.com/anthropics/claude-agent-sdk-demos/tree/main/hello-world. The project is meant to be cloned by a developer who wants to begin from repo code. It is one of two suggested first steps, alongside the Agent SDK quickstart, for people who have not built with the SDK yet.